A plant manager is mapping two routines for her team: turning a customer's price request into a quote, and getting the morning numbers out. She needs to know where the step that merges the plant's data falls in each one.

In the Claude for Manufacturing plugin, that step is the data-consolidate skill, which joins scheduled exports and connector data into one working dataset. It belongs to two chains, which are ordered sequences of skills.

In Chain 1, "RFQ to quote" (an RFQ is a request for quotation), data-consolidate is step 2. It runs after `customer-inquiry-intake` and before `quote-build`. In Chain 3, "Morning plant pulse," it is step 1 and feeds `daily-production-report`. On the manager's map, consolidation comes second when quoting and first when preparing the morning report.